**Data-derived paths and the flow directory boundary**

A data-derived path is any path that comes from eval records, such as an id or a `ref`. On custom eval and hillclimb pages in the `claude-api` skill it is handled as data and checked before use. The page may read, inline or link it only when it is a regular file that resolves inside the flow directory (`.claude/hillclimb/<flow>/` in the standard layout). Four forms are always refused: symlinks, paths containing `..`, absolute paths and URLs. An inputs review page uses the directory its inputs came from as the boundary instead.